**An old tutorial tells me to hand Claude a fixed token allowance for reasoning. Starting fresh on Claude Opus 4.6, should I copy that?**

Don't build new code on it. The tutorial describes extended thinking, the manual mode where you set `budget_tokens` yourself, and that mode is deprecated on Claude Opus 4.6. The supported approach on this model is adaptive thinking, in which Claude Opus 4.6 decides for itself how much to think. You still have influence: the effort parameter steers adaptive thinking, so you adjust effort instead of picking a token number. When you leave effort unset on the Claude API, Claude Opus 4.6 uses its default of `high`.